Kenji teaches an evening coding workshop and wants his students to build an agent whose tool calls run from code that Claude writes. Before the session, he has to tell everyone what to install so nobody gets stuck on versions.

The Claude Cookbook tutorial on Programmatic Tool Calling (PTC), published November 24, 2025, covers this with the Claude API. PTC lets Claude write code that calls tools in the Code Execution environment. The tutorial needs three things: Python 3.11 or higher, an Anthropic API key, and version 0.72 or later of the Anthropic Python SDK. Its code sets the model as follows:

```python
MODEL = "claude-sonnet-4-6"
```

Kenji's students should also be comfortable with async/await, functions and basic data structures in Python, and have a basic understanding of agentic patterns and tool calling.